**Q: I put my artifact on my Claude profile, and it passed the check. I assumed that would list it on Explore automatically, but I can't find it there. Did something go wrong?**

Nothing went wrong. Adding an artifact to a Claude profile doesn't put it on Explore. The step places the artifact on your profile, the page at claude.ai/u/your-username where you share what you've made, and it makes the artifact public. Anthropic may feature the artifact on Explore, but adding it to your profile doesn't guarantee that. Claude profiles are in beta on Ultra plans, which are also the plans that can add artifacts.